A special education co-teacher is adapting a lesson that targets only one narrow piece of a broad standard. She asks whether the tiers will be built on the broad statement or on the specific piece.

Either is possible under Anthropic's `k12-lesson-differentiation` skill. The skill looks up standards with `find_standard_statement`, a tool of the Learning Commons Knowledge Graph connector. When a returned standard has children, they arrive alongside it in a `subStandards` array. The skill tells Claude to use whichever is most relevant to the user's request: the standard itself or one of its sub-standards. Whichever one is chosen supplies the verbatim statement text, the `code` and the `caseIdentifierUUID` that the later Knowledge Graph calls depend on.